**Unexpected underscores in a file saved from an MCP App**

When a file downloaded from an MCP App in Claude shows `_` where another character was intended, the requested name probably contained something like `%`, `:`, `"`, `*`, `<`, `>`, `|`, `~`, or `\`. Characters such as these are turned into underscores. An encoded space is one case: `%20` is never decoded, and its `%` is among the replaced characters. Typing a real space avoids the problem, as in `file:///monthly report.csv`. The place to correct the name is the last path segment of the `uri` passed to `app.downloadFile`.